# The Bootstrap Address in Claude for Government

A fresh install of Claude Desktop connects to claude.ai. One setting, `bootstrapUrl`, tells the app where to reach Claude for Government instead. Its value is known as the bootstrap address, and it has two parts: the Claude for Government host and a fixed path.

```text
https://<claude-for-government-host>/gateway-api/user/bootstrap
```

The host is the domain name that the agency already uses to access Claude for Government. An administrator who does not know it can get it from the agency's Anthropic representative. The path is always `/gateway-api/user/bootstrap`, and it has to be typed out in full, because Claude Desktop uses the address exactly as entered.

## One address for the whole agency

The bootstrap address does not vary by person or by machine. Every device and user in the agency shares it, and it contains no credentials and no user information. For that reason a single configuration profile holding the address is safe to push to the entire fleet. Knowing the address is not enough to retrieve anything, since a request that arrives without a signed-in session is refused.

## What differs per user

The parts that vary arrive after sign-in, when Claude Desktop downloads the configuration for the signed-in user. That configuration covers:

- product availability
- tools, connectors, and plugins
- network and folder limits
- a banner message
- telemetry, update, and restart settings

Administrators manage all of these in the Claude for Government portal. Model choice has its own origin: the models offered to a user come from that user's seat tier.